An operations lead at a growing software firm wants to know whether a company with thousands of staff has ever handed an AI assistant to every kind of team, rather than only to its developers. Anthropic's customer story about Canva describes such a case. Canva is a design and collaboration platform in the Asia Pacific region with over 5,000 employees. It gave its teams Claude for Work, which the story lists under the Enterprise plan. According to Anthropic, the result was rapid demand and widespread adoption across the organization, and Claude became a popular "go-to" tool. The users ranged from engineers to product managers, so the rollout was not limited to one technical department.